AI Fluency for Scientists is a Claude Academy course, currently labeled beta. It is a structured program that teaches learners how to approach their work in an AI-fluent way. The course contains 40 lessons and takes about 3 hours to finish. Completing it does not earn a badge, because the course offers no completion badge.